**Worked example: an agency's week with the Fibery plugin for Claude**

Fibery's Claude marketplace listing names agencies, alongside startups, enterprises and non-profits, among the organizations that use the Fibery work platform for things like client projects, sales CRM, hiring, OKRs, customer feedback and product roadmaps. Consider a hypothetical agency that tracks its deals, client work and hiring in Fibery and has connected Claude through the Fibery plugin.

On Monday the account lead asks, "What happened with the Acme deal this week?" The listing says Claude answers questions of this kind by searching Fibery records, documents, comments and activity history. A hiring manager asks, "Who's still waiting on interview feedback?" and wants to see the answer again later, so she has it kept as a live report, which the listing says Claude can do with answers worth keeping.

Midweek, after a client call, the project lead asks Claude to turn the meeting notes into assigned tasks and then to write a client update from the open tasks. On Friday the same lead needs a change made across many entries. Updating a hundred records at once is one of the jobs the listing describes, as is drafting release notes from what shipped in the month.

The plugin's tool list includes several tools whose names refer to tabs, comments and files: `add_chart_tab`, `add_metric_tab` and `add_table_tab` for tabs; `add_comment`, `add_inline_comments` and `add_suggestion_comments` for comments; and `add_file_from_url` and `attach_files` for files.